Three weeks into a new job, a backend developer is asked to change a billing function. The company's code is split among many repositories, most of them private, and he cannot tell where the function is defined or which services depend on it. He wonders whether Claude could help with code spread out this way.

The Sourcegraph connector in the Claude marketplace addresses this case. According to its listing, the connector enables four kinds of work across an entire codebase: semantic code search (searching code by meaning), symbol lookup (finding named elements such as functions), file retrieval and repository navigation. The listing says explicitly that this coverage includes private and multi-repo setups, which matches his situation on both counts.

These abilities come from Sourcegraph's code intelligence APIs, to which the connector links Claude. He can add it with the "Add to Claude" button on the Sourcegraph listing.